Asking for the old and new billing scopes together during a migration doesn't work in Linked billing, the beta Claude Platform feature that lets customers pay for Claude usage through their own organization. Adding `offline_access` to the old scope in hopes of a refresh token fails the same way. In each case the pushed authorization request is rejected with `invalid_scope`. The cause is a rule on the deprecated scope `org:billing_attribution`: send it by itself, never alongside `billing:attribution` or `offline_access`.